A ski-resort operator's developer builds a housekeeping tool for old claude.ai projects. The tool parses refusal messages with a pattern that looks for `Needed one of:`. Read calls produce helpful alerts, but refused deletions show a blank where the missing permission belongs.

The Compliance API answers a call beyond a key's scopes (its granted permissions) with HTTP 403 and `error.type` of `permission_error`. The key's own scopes follow `Got:`, and the scopes the endpoint accepts follow `Needed one of:`:

```json
{
  "error": {
    "type": "permission_error",
    "message": "Missing required scopes. Got: ['read:compliance_activities'] Needed one of: ['read:compliance_user_data', 'read:org_audit']"
  }
}
```

Delete endpoints word the second part differently, as `Needed: [...]`. The tool's pattern has to accept both labels, and then the alert can print both lists for reads and deletions alike.